**How reliable is importing memory from another AI provider into Claude? Can I count on every item making it across?**

Don't count on a perfect transfer. Memory imports into Claude are experimental and still in active development, and Claude may not always successfully incorporate the memories you import. That caveat applies on both the new and the legacy memory experience. After importing, check the result: legacy users can click "Manage edits," while users of the new experience review entries in the memory panel. Anything missing can be added to Claude's memory through Settings. If your previous service can generate files, a Markdown export also gives you a copy to compare against.